**Automatic resends don't clear a `402` or `403`**

A loop that resends identical requests won't get past a linked billing `402` or `403`, because the refusal continues for as long as its cause does. Claude Platform OAuth (beta) has one exception, tied to the first seconds of a new connection between a customer's organization and your user profile. Such a connection normally works straight away but may take about 10 seconds, counted from the code exchange. One more attempt after that point is the right response when the error is `user_profile_billing_not_authorized`.